Evals come first when a Claude Fable 5.1 workload is routine or needs low latency: once they show that quality holds, the workload can move down to `medium` or `low`. In the other direction, agentic and coding jobs that depend most on capability can move up to `xhigh` or `max`. With `high` in the middle as the default, that makes five levels, all of which Claude Fable 5.1 accepts. They are values of the effort parameter, which the Messages API reads from `output_config.effort`.